**How do I record a browser routine in Claude in Chrome and keep it for later? I can't find a record button.**

A missing button may mean your side panel is running as a Claude Cowork session, where recording isn't available. Recorded workflows work only in the classic side panel of the Claude in Chrome extension. You can switch by clicking the three dots in the side panel's upper right corner and selecting "Switch back to classic." Then:

1. Click the record icon in the extension panel.
2. Perform the steps you want Claude to learn.
3. Stop recording when you have finished.
4. Save the workflow as a shortcut for future use.

Saved shortcuts appear when you type "/" in the chat.